A dental group's marketing analyst must show his partners, at a glance, what is broken on the site and whether a nearby clinic is beating them online.

Two tables in the output of the `/seo-audit` skill serve him. The skill is part of Anthropic's marketing plugin in anthropics/knowledge-work-plugins. In the technical SEO checklist, each check gets a status of Pass, Fail or Warning:

```
| Check | Status | Details |
```

The competitor comparison summary sets the site beside its rivals and names a winner for each row:

```
| Dimension | Your Site | Competitor A | Competitor B | Winner |
```

The skill has Claude include rows for keyword count, content depth, publishing frequency, backlink signals, technical score and SERP (search results page) feature presence. Running `/seo-audit` as a full site audit produces both tables.